**Roughly how many more output tokens does a memo-style answer take than a label plus summary?**

Six times as many, in Anthropic's answer-format test on Claude Sonnet 5. The job was triaging 20 issues with prompt caching on, three runs per instruction. The baseline, run August 18, 2026, asked for exactly two lines, a `LABEL:` and a `SUMMARY:` of one or two sentences. The memo version, run August 19, asked for six headed sections: problem summary, evidence, duplicate check, recommended label, next steps, and confidence. It also said "Be thorough and explicit." Thinking was left at the model's default, and thinking tokens were counted in the output totals. The memo had a `max_tokens` of 3,000, which no response reached.